"Confirm Cleanup + Upgrade Posture" is step 5 of the Video SDK Web runbook in the Zoom plugin, a Claude plugin for planning, building and debugging Zoom integrations. For cleanup, it tells a Zoom Video SDK Web app to leave or end the session and release its helper and client resources. It also says to remove listeners so that a rejoin does not produce duplicate callbacks. For upgrades, it says to re-check SDK version compatibility before deployment updates.